Partway through linking an AWS account or a Google Cloud project to an Anthropic organization, you may be asked what purpose the account serves. Does it support you and your own team, or does it run something that people outside your business use? Anthropic's Verification Portal offers one choice for each case. The first is labeled **Internal use**, and the second is labeled **Customer use**.